The `.archive()` call in Claude Managed Agents retires a resource for good, because the platform offers no unarchive operation for any resource type. An agent, environment, session, vault or credential that has been archived becomes read-only, and an archived memory store stops accepting writes. For that reason `.archive()` should not appear in routine cleanup code for a session, or for a production agent, environment, vault or memory store. Archive or delete one of these only when the user explicitly asks for it.